An inventory job at a consulting firm keeps reporting exactly 20 key configs, although Amara, who maintains it, knows the organization has more than that. Nothing fails, and the count never moves.

The job calls the Claude API's List External Keys endpoint, `GET /v1/organizations/external_keys`, without a `limit`. That optional query parameter sets the number of results per page, and its default is 20. It accepts values from a minimum of 1 to a maximum of 100. Amara raises it to the top of the range:

```bash
curl "https://api.anthropic.com/v1/organizations/external_keys?limit=100" \
    -H 'anthropic-version: 2026-10-21' \
    -H "Authorization: Bearer $ANTHROPIC_API_KEY"
```

One page holds at most 100 external key configs. For anything beyond that, the job has to take the `next_page` cursor from the response and send it back as `?page=`.